**Q: I already use `betaRefusalFallbackMiddleware`. I'll just add the auto-resume middleware next to it in the array, right?**

No, the two can't be combined. In the Anthropic TypeScript SDK, `betaAutoResumeMiddleware`, which finishes turns that stop at `max_tokens`, the server timeout or `pause_turn`, does not work together with `betaRefusalFallbackMiddleware`.

If you want auto-resume and still need to handle refusals, use the `fallbacks` request param instead, where it is available. Keep its timing limit in mind: fallbacks are not tried once a turn has resumed. Also, with auto-resume on, a fallback model starts the text again, so text that came before a `fallback` block can be repeated after it.